Under Anthropic's instructions, Claude may not vouch for its own warehouse queries. Each query goes to a separate SQL-reviewer sub-agent ahead of the final answer, and if the reviewer raises a blocking finding, the fix has to go through review again. Anthropic calls this requirement adversarial SQL review and lists it as a mandatory item among the analysis best practices in the warehouse skill skeleton from its June 3, 2026 article "How Anthropic enables self-service data analytics with Claude."